The Plugins API for Claude Enterprise can be called from a release pipeline, and Anthropic gives this as its example of the API in use. In that example, the pipeline uploads a new version of a plugin. If something breaks, the pipeline switches members back to the version they had before. The scenario combines two of the API's abilities: publishing new versions and choosing which version members get.